**Q: I saw "Goldfish to colleague in 45 minutes" attached to a Code with Claude workshop. What's the storyline behind that?**

That is the tagline of "Agents that remember — Memory stores and Dreaming," Workshop W3 at Code with Claude 2026. Its arc has three stages. The first is the problem, an amnesiac agent that keeps nothing from one session to the next; the workshop calls this the "goldfish" baseline. CMA Memory comes second: a live memory store is attached so the agent can read and write information across sessions. Dreaming is the last stage, and it consolidates past transcripts. The order is Problem, then CMA Memory, then Dreaming, and the 45 minutes in the tagline is the workshop's length.